**The `resource_metadata` pointer and the well-known URI in MCP**

`resource_metadata` is the parameter in the `WWW-Authenticate` header that points a client to an MCP server's Protected Resource Metadata (PRM) document. Under Model Context Protocol (MCP) authorization, version 2026-07-28, an HTTP-based server must include this pointer or serve the PRM document at a well-known URI, and it can do both. When the pointer is missing, the client first tries `/.well-known/oauth-protected-resource` followed by the path of the MCP endpoint, then tries the same URL without the path.